Safari-like behavior in a Zoom App on macOS traces to the engine that the Zoom client embeds there, WKWebView, which is WebKit. The same app on Windows runs in the Chromium-based WebView2, noted for good DevTools. On mobile, iOS uses WKWebView and Android uses WebView, each with a mobile viewport. Camera mode and some other surfaces rely on CEF, meaning Chromium Embedded. This per-platform mapping for Zoom's embedded browser appears in the Zoom Apps architecture reference of the partner-built Zoom plugin in Anthropic's knowledge-work-plugins GitHub repository.